**Session threads in Claude Managed Agents**

A multiagent session in Claude Managed Agents (beta, header `anthropic-beta: managed-agents-2026-04-01`) involves subagents, and each subagent has its own event stream. The API calls such a per-subagent stream a *session thread*. Threads belong to a session, so every thread endpoint sits beneath `/v1/sessions/{session_id}/threads`.

The entry point is ListThreads, `GET /v1/sessions/{session_id}/threads`. Its result is paginated, so an application that wants every thread of a session reads all the pages.

GetThread, `GET /v1/sessions/{session_id}/threads/{thread_id}`, returns a single thread. The object carries five pieces of information:

- `agent`, a snapshot of the agent
- `status`
- `parent_thread_id`
- `stats`
- `usage`

The thread object is separate from the thread's events, which are read in one of two ways. ListThreadEvents, `GET /v1/sessions/{session_id}/threads/{thread_id}/events`, gives past events in pages. StreamThreadEvents, `GET /v1/sessions/{session_id}/threads/{thread_id}/stream`, delivers that one thread over server-sent events (SSE).

Four of the five thread operations are therefore reads. The fifth is ArchiveThread, a `POST` to `/v1/sessions/{session_id}/threads/{thread_id}/archive`, which archives the thread.

Python and TypeScript share the same SDK method names, all under `client.beta`: `sessions.threads.list`, `sessions.threads.retrieve` and `sessions.threads.archive` for the threads themselves, and `sessions.threads.events.list` and `sessions.threads.events.stream` for their events. The SDK adds the beta header to these calls automatically.